A cleanup step that strips blank-looking content before resending a conversation can remove something the Claude Messages API requires. Consider this block, returned ahead of a tool call:

```json
{ "type": "thinking", "thinking": "", "signature": "EosnCkYICxIMMb3L" }
```

It shows no readable text, yet it also holds a `signature`, and it must stay while tools are in use. This is the `thinking` block. When your code rebuilds the `assistant` message for the follow-up request, include it along with the `tool_use` block, Claude's request to run a tool.